**Q: I assumed `search_meetings` on the Zoom MCP server is just a filter over meeting metadata. Is that how it works?**

No. According to the `zoom-mcp` skill in the partner-built Zoom plugin for Claude (in Anthropic's knowledge-work-plugins repository), `search_meetings` uses AI Companion retrieval rather than a plain metadata filter. The skill describes this capability as semantic meeting search, and it notes that useful results depend on Zoom account features such as Smart Recording and Meeting Summary. Those settings do not replace the required OAuth scopes.

For the shape of the response and the way scopes behave, the skill tells Claude to treat the live MCP (Model Context Protocol) server as authoritative.